**Q: My GitHub pull request had two Claude labels, and now one has vanished. Did PR Steward quit?**

That depends on which label is gone. PR Steward, the Claude agent that pushes fixes to pull requests you open, uses two:

- `claude-pr-steward-watching` is there while PR Steward watches the pull request.
- `claude-pr-steward-is-working` is there while it works, for example on a failing test.

If `claude-pr-steward-is-working` disappeared, a piece of work has ended. PR Steward takes that label off itself at that point and goes on watching the pull request, so it hasn't quit. The watching label is the one tied to stopping: removing `claude-pr-steward-watching` stops PR Steward on that pull request.